**Q: Claude Tag can use a certain connection in our team's Slack channel, but in a group DM with two teammates it can't. What does it actually have access to there?**

In a Slack group DM, a direct message among several people, Claude Tag uses the connections, instructions, and repositories that an admin set for the workspace and for the organization. A connection that an admin attached to one channel doesn't apply in the group DM. If your team's connection was attached only to that channel, this explains the difference you see.

You also can't add the connection to the group DM itself, since a group DM has no Configure page for its own instructions or connections. For a task that depends on a channel's connection, ask Claude in that channel.